Topaz video upscale is the tool that the QuickDesign CLI skill directs Claude to when a final video turns out too low in resolution. It is documented in the card `models/topaz-video-upscale.md`. The skill treats upscaling as a post-pipeline step, so in a multi-segment job Claude first concatenates the segments into one file and then runs Topaz on the joined result.